A consultant preparing a client's quarterly sales review is happy with the analysis that Claude produced in Claude.ai, but she wants the document to look more like a formal business report. She is about to spend an evening restyling it by hand.

The look can be requested in the prompt. Asking Claude for "professional design" or "sophisticated formatting" helps, along with specifying visual hierarchy, strategic color accents and proper whitespace. A prompt can also name details such as serif fonts, tight spacing and embedded PNG charts, and it can tell Claude to opt out of its default styles. She writes:

```
Create this as a professional document with clean serif fonts,
information dense with tight spacing, proper text hierarchy, and
embedded PNG charts that integrate into the layout. Use proper
business style. Opt out of using your default styles.
```